**Prerequisite for the Encryption key setting**

*Quick one. What has to be true of a Claude workspace before its Encryption key setting appears?*

It has to retain data. The **Encryption key** setting, which belongs to customer-managed encryption keys (CMEK), exists only on a workspace that retains data, so a workspace that doesn't retain data simply won't show it. Select **Standard data retention** for that workspace first, then look for the setting again. Don't confuse it with the **Encryption keys** section (plural) in the Claude Console, which you reach by selecting **Organization** from the dropdown menu at the top of the Data retention page.